**Which role should our on-call engineers get for triaging flagged sessions?**

*We're assigning roles in self-hosted Claude Managed Agents. I'd expect `developer` to have more risk detection rights than `user`, maybe enough to clear false alarms.*

For these risk detection actions, `developer` and `user` have identical access: both can run a check, and neither can do the other four.

| Action | `admin` | `developer` or `user` |
| --- | --- | --- |
| Run a check | Yes | Yes |
| Turn risk detection on or off | Yes | No |
| Select agents | Yes | No |
| See what a check cost | Yes | No |
| Dismiss a session | Yes | No |

Clearing a false alarm means dismissing the session, which removes its flag and requires `admin`. Either give those engineers that role or have them pass dismissals to an administrator.